# Code review: a Managed Agents setup with Linear and a `curl` call

The change under review configures a Claude Managed Agents agent with the Linear MCP (Model Context Protocol) server and the built-in toolset. It also has the agent call a second service using `curl`.

```json
{
  "mcp_servers": [
    { "type": "url", "name": "linear", "url": "https://mcp.linear.app/mcp" }
  ],
  "tools": [
    {
      "type": "agent_toolset_20260401"
    },
    { "type": "mcp_toolset", "mcp_server_name": "linear" }
  ]
}
```

**Comment 1: the trailing slash is harmless.** The author worried that the credential in the vault, the platform's credential store, was saved with `https://mcp.linear.app/mcp/` as its `mcp_server_url`. Matching is normalized: trailing slashes and default ports are removed, and scheme and host are lowercased. The two URLs match.

**Comment 2: the `curl` secret belongs in an `environment_variable` credential.** That type fits any service that authenticates through an environment variable, including CLIs, SDKs and `curl` run from the `bash` tool, provided the client sends the secret verbatim in the request.

**Comment 3: drop the planned read-back test.** The author proposed fetching the credential and comparing the stored secret with the original. That cannot work, since `secret_value`, `token`, `access_token`, `refresh_token` and `client_secret` are write-only and never appear in an API response.

**Comment 4: no setting is needed for long results.** Any tool output over 100,000 characters (about 25,000 tokens) is moved to a sandbox file automatically. The agent receives the file path with a shortened preview and can fetch everything with `read`. This holds for both the `bash` output and the Linear MCP results, and the threshold counts characters, not tokens.